The head of a small marketing team at a bicycle accessories company faced a crowded month: plan the launch of a new product line, work out what was changing in the category, and write up the last three months for the board. She wanted to know whether such jobs suited the research tool in her Microsoft subscription.

All three match examples that Anthropic gave on September 24, 2025, when it announced Claude in Microsoft 365 Copilot. For Researcher, Microsoft's reasoning agent, powered by Claude Opus 4.1, Anthropic named building a detailed go-to-market strategy, analyzing emerging product trends and creating a comprehensive quarterly report as in-depth work where users could select their preferred model. Researcher handles complex, multistep research across the web, trusted third-party data and work content. To choose Claude there, she had to be a licensed customer who opted in through Microsoft's Frontier Program.